For Claude to read metrics, monitors, and dashboards from Datadog in a Claude Tag channel, the API key alone is not enough. Those reads depend on a second value that is easy to skip because the connect form doesn't require it. The value is the Datadog Application key, created under the same service account as the API key, and it belongs in the form field labeled "Claude's application key".